**Q: My hook on the Grep tool stopped firing after an upgrade. Aren't Grep and Glob always registered in TypeScript Agent SDK sessions?**

They were until version 0.3.162. That release of the Claude Agent SDK for TypeScript made sessions on native builds default to fast embedded `find`/`grep` search in Bash, matching the interactive CLI, instead of always registering the dedicated Grep and Glob tools. On a native build, that change is the likely reason your hook went quiet.

To keep the dedicated tools, for example to intercept searches through hooks or `canUseTool`, name them in the `tools` option or reference them in `allowedTools`. If you intercept with `canUseTool`, note that `allowedTools` shadows that callback, and version 0.3.198 added a runtime warning for that combination.